Imagine an operations manager who sorts stoppages by minutes lost and finds the machine that is still broken at the very bottom, listed with a zero beneath a handful of brief jams.

The downtime record contract in the claude-for-manufacturing plugin, from the GitHub repository anthropics/claude-plugins-official, is written to prevent that result. Its `duration_minutes` field, an integer or null, stays null while `ended_at` is null and the machine is still down. It is never computed as zero, since a zero would rank an ongoing outage last in a log sorted by minutes, which the contract calls "exactly backwards." The contract describes the rule as `absent-is-not-zero.md` applied to one field. The `breakdown-diagnosis` skill emits:

```yaml
ended_at: null
duration_minutes: null
```

In the contract's worked example, `daily-production-report` leads its exceptions section with such a stoppage and prices it as unpriced so far rather than zero minutes.